**Q: Our new MCP server is on a private host, and we manage its DNS ourselves. Does it need anything beyond `mcp.allowed_hostnames` in self-hosted Claude Managed Agents?**

It does. A new private host whose DNS records you control must also be listed by name under `mcp.private_hostnames`, and that entry leaves the port out.

The rule in `mcp.allowed_hostnames` runs the other way. An entry with no port there allows every port on the host, so name each port in use. For a host on port 443, the allowed entry would be `mcp.example.com:443`, while the private entry would be `mcp.example.com`.

When you set up workload authorization grants (beta), check every host entry in the settings file for these cases, including older entries.